`phone:delete:call_log` is the granular OAuth scope that the Zoom plugin's scopes reference ties to two Zoom Phone endpoints, Delete a user's call log and Delete a user's call history. Both endpoints list it in three forms: the unsuffixed `phone:delete:call_log`, `phone:delete:call_log:admin` and `phone:delete:call_log:master`. The Zoom plugin is a partner-built Claude plugin in the anthropics/knowledge-work-plugins repository, and its reference maps Zoom API endpoints to scopes.